A hotel booking agent reserves rooms through a function in the developer's Rust service. The loop assumes that a request to run the function always appears before any result for it, so it could book a room for a call that was already settled. In a Claude Managed Agents stream, the server's `UserCustomToolResult` event can arrive before the custom tool call itself.

The remedy with the Rust SDK's beta events is a closed set of IDs that already have results. On each result, remove the ID from `approved` (your map of allowed calls waiting to run) and insert it into `closed`. A guard arm placed ahead of the normal handler skips closed calls:

```rust
let mut closed = std::collections::HashSet::new();

// Arms in the match on BetaManagedAgentsStreamSessionEvents (Event):
Event::AgentCustomToolUse(call) if closed.contains(&call.id) => {}
Event::UserCustomToolResult(result) => {
    approved.remove(&result.custom_tool_use_id);
    closed.insert(result.custom_tool_use_id);
}
```

Removing the entry from `approved` also stops a later confirmation echo from running the call.